**Why pr-review-crew's sandbox should stay on**

The CI README of Anthropic's pr-review-crew quickstart tells users to keep the sandbox on, and the reason lies in where some approval counts come from. For changes rated low or medium risk, the number of people who must approve is taken from a report, and the job that writes it is the one that ran the pull request's code in the sandbox. The crew's report therefore feeds the `review-crew / people` check for those changes.